**Curious about the mechanics: how does the model actually know its task budget is shrinking while it works?**

The server tells it. When a Claude API request includes `task_budget` in `output_config` (beta, header `task-budgets-2026-03-13`), a budget-countdown marker is injected server-side throughout the conversation. The marker shows how many tokens remain in the current agentic loop, which is everything Claude does in response to one user message that carries no tool results.

The figure moves as the model generates thinking, tool calls and output, and also as it processes tool results. A supported model such as `claude-opus-5-6` uses this signal to pace itself and finish gracefully as the budget is consumed. Only the model sees the countdown; API responses do not include it.